**Where does the quick scoring in Agent Battle live, and what else is in that folder?**

Look in `harness/`, inside the `agent-battle/` directory of Anthropic's `anthropics/cwc-workshops` repository. It contains logging, the `--eval` probes, `verify.py` and a Messages-API reference. The probes are single-turn decision tests that score your agent's configuration and report which ones it gets wrong. They take about 30 to 60 seconds and involve no Minecraft run, so luck with ore veins plays no part, and feedback comes faster than from a full 5-minute run. You start them through the agent script:

```bash
python3 my_agent.py --eval
```